Losing a discount on early usage is the risk when a company starts sending requests to Claude Platform on AWS too soon, since discounts never reach back to usage from before the private offer was accepted. Speaking with an account representative, at either AWS or Anthropic, ahead of getting started is how to make sure discounts are applied correctly. The advice is aimed at customers who already have an Amazon Bedrock private offer.